No more than 500 remote sessions fit in one response from the Compliance API list for Claude Enterprise organizations, and 100 is the ceiling unless `limit` says otherwise. The most recently created arrive first, since `order_by=created_at` is the default. Longer listings from `GET /v1/compliance/apps/sessions/remote` therefore need repeated requests: process `data`, then look at the token that accompanies it, as in this fragment.

```json
"next_page": "page_AAEfMk93cXpYdGxrZXk"
```

A `null` there signals the end. Any other `next_page` value goes back on the following request as `page`.